**True or false: five claims about Message Batches API prices and model access**

Prices here are batch rates per MTok (million tokens).

**1. "Claude Haiku 5.5 has a single batch price."**
False. For prompts up to 100,000 tokens it is $0.05 input and $0.25 output. For prompts over 100,000 tokens it is $0.25 and $1.25. Both rates are below Claude Haiku 4.5, which costs $0.50 and $2.50.

**2. "Claude Fable 5.2 is cheaper in batches than earlier Fable versions."**
True. It costs $4 input and $20 output, against $5 and $25 for Claude Fable 5.1 and Claude Fable 5. The limited-availability Mythos models mirror this: Claude Mythos 5.2 costs $4 and $20, and Claude Mythos 5.1 and Claude Mythos 5 cost $5 and $25.

**3. "Any organization willing to pay can use Claude Mythos 5.2."**
False. Limited-access models, including Claude Mythos 5.2, 5.1 and 5, are open only to organizations verified through Anthropic's verification programs, such as the Cyber Verification Program. An organization applies to whichever program covers its use case.

**4. "Claude Opus 4.1 and Claude Opus 4 list higher batch rates than any Fable model."**
True. Both list $7.50 input and $37.50 output, and both are retired. Claude Opus 4.1 remains on Claude Models on Google Cloud (Google managed) and Bedrock, and Claude Opus 4 on Claude Models on Google Cloud (Google managed).

**5. "Claude Sonnet 4.5 and Claude Sonnet 4 survive on the same platform."**
False. They share listed rates of $1.50 input and $7.50 output, but Claude Sonnet 4.5 is retired except on Amazon Bedrock (bedrock-runtime), and Claude Sonnet 4 is retired except on Claude Models on Google Cloud (Google managed).